Creation time is the only moment some organizations on Claude Platform on AWS can select the **Enterprise Frontier Safeguards** card, since the Claude Console blocks it on their existing **Legacy ZDR** workspaces. They add the bucket beforehand and confirm that it passes **Test setup**. While creating the workspace they pick the card, and the bucket under both storage settings. This order for the beta applies to organizations with a Legacy Zero Data Retention (ZDR) arrangement.